The team behind a project-management assistant connects its agent to several external tool servers. Each time someone adds a server to the agent, they must also remember to copy its domain into a hand-kept list of permitted hosts, and the two lists keep drifting apart.

Claude Managed Agents has a switch for this. In an environment (the reusable template for the agent's container) that uses `limited` networking, the field `allow_mcp_servers` permits the MCP server endpoints configured on the agent without listing them in `allowed_hosts`. It defaults to `false`, so it has to be set explicitly:

```json
{
  "networking": {
    "type": "limited",
    "allow_mcp_servers": true
  }
}
```

With this in place, the team can drop the MCP server domains from `allowed_hosts`. The policy remains deny-by-default for everything else; the switch covers the agent's configured MCP server endpoints.